**My understanding is that Shopping by Supraise does more than one-off searches, and that I can collect items as I chat and check on orders later. Is that correct?**

That is correct on both counts. The Shopping by Supraise plugin lets you build a cart over the course of a conversation with Claude, so you could add one item early in the chat and another after a later search. It also lets you track orders. Carts and orders both need a Supraise account. A cart built in the conversation is still unpaid, because review and payment always take place on supraise.com and nothing is bought inside Claude.